**Making the sales sheet look like ours**

The brand designer at a payroll startup, Inès, keeps receiving internal sales materials in default colors that she has to restyle by hand. The sales lead is about to have Claude produce a new set of competitor reference sheets, and Inès would like them to arrive already resembling the company's other materials.

These sheets are battlecards, and Claude can match them to a brand's colors and fonts if it is shown an example. The method is an upload: a screenshot of the company's website or of its sales materials, added to the conversation in which the battlecards are requested. Inès captures the homepage and passes the image to the sales lead, who uploads it to Claude and asks for the battlecard to follow that look. This step is only needed when brand matching is wanted.